cloudflared is the tunnel agent in an Anthropic MCP tunnel, holding the outbound-only connection to the Anthropic tunnel edge. In the manual-credentials flow set up by `/create-docker-mcp-tunnel`, its Docker Compose service must run with this command:

```yaml
    command: tunnel --no-autoupdate run --url http://localhost:8080
```

The `--url` flag is required in this flow. No ingress rules are pushed server-side, so a cloudflared started without the flag returns 503 for every request.